A candle maker reads through a long calendar of draft captions. The first few sound like her, but by the tenth she feels she is reading a department store catalog, and she wants to know what happened.

The canva-creator skill in Anthropic's Small Business plugin names this failure caption voice drift. Its gotchas file warns that when 12–20 captions are drafted in one pass, the tone tends to shift. Early captions follow the brief's voice markers, the short descriptions of tone such as "warm, conversational", while later ones slip into generic marketing copy. The file adds that owners notice immediately.

Its example sets Post 1, "Our handmade candles are the perfect summer gift 🌿", against Post 10, "Elevate your ambiance with our artisanal fragrance collection." The first matches the brief, and the second is labeled corporate drift. The skill's remedy begins with anchoring on voice markers before drafting.